**Q: Can smaller models do the bulk translating in a migration while bigger ones check the work? I think that's how it's meant to go.**

That is an option Anthropic describes. In its six-step code migration process for Claude Code (July 16, 2026), step 3 ("Translate everything") and the remaining steps all run the same multi-agent loop architecture: implement, review, and fix. Implementer work can be offloaded to smaller models while reviewers stay on larger ones.

As an example, Mike Krieger, co-lead of Anthropic Labs, used Claude Sonnet when he fanned out 12 subagents for the main migration of his Python codebase to TypeScript.